**Calling Foundry with a token and no API key**

A self-hosted Claude Managed Agents server can reach Microsoft Foundry without a Foundry API key. Assign an identity an Azure role on the Foundry resource that permits calling its model deployments. A managed identity qualifies, as does a workload identity on Azure Kubernetes Service, or a service principal configured through `AZURE_TENANT_ID`, `AZURE_CLIENT_ID`, and `AZURE_CLIENT_SECRET`. As long as `ANTHROPIC_FOUNDRY_API_KEY` has not been set, the server obtains a token for that identity through Microsoft Entra ID.